Someone who admires the look of an existing website may want a live site of their own that follows the same design but carries their own name and wording. Turning a liked website into such a site is the job of a plugin from WeInc in the Claude marketplace, called Copy Any Design.